Which customers have to be eligible for Enterprise Frontier Safeguards (EFS) depends partly on what end users can do in a company's Claude-based product. If they can submit open-ended prompts and receive open-ended output in return, the product counts as a promptable offering. A product that fails that test is non-promptable. A company offering EFS for customer traffic (beta) answers this question when it chooses its path, alongside the question of who holds the key and bucket.